# Worked example: tracing a path to Slack's identifiers under `sources.model`

An engineer using the Anthropic Terraform provider has an `anthropic_beta_claude_tag_slack_channel` resource, which stands for a Slack channel set up for Claude Tag. She wants the attribute path under the `model` setting that ends in Slack's own channel and workspace identifiers.

**Step 1: choose the setting.** The resource's `sources` attribute is split into one nested schema per setting, including `sources.guest_policy`, `sources.instructions`, `sources.model` and `sources.reply_mode`. The attributes in them are read-only. She picks `sources.model`.

**Step 2: choose the block.** Six read-only nested attributes sit under `sources.model`: `default`, `slack_channel`, `slack_default`, `slack_grid_channel`, `slack_parent_channel` and `slack_workspace`. The identical six exist under `sources.instructions` and `sources.reply_mode`. She takes `slack_grid_channel`.

**Step 3: go one level deeper.** The `slack_grid_channel` block contains a read-only nested attribute named `slack`, which holds Slack's own identifiers for the channel under another workspace.

**Step 4: read the two strings.** The `slack` block has `channel_id` and `workspace_id`, both read-only.

```text
sources.model.slack_grid_channel.slack.channel_id
sources.model.slack_grid_channel.slack.workspace_id
```

The first is Slack's identifier for the channel, and it begins with `C` or `G`, as in the documentation's sample value `C0456EFGH`. The second is Slack's identifier for the workspace the channel is in, and it begins with `T`, as in the sample value `T0123ABCD`.

Had she started from `sources.instructions`, steps 3 and 4 would be unchanged, because that schema's `slack_grid_channel` block holds the same nested `slack` attribute with the same two strings.